For the third week in a row, a support operations lead has corrected the same mistake in his team's automated assistant. He wonders whether anyone has built one that remembers being corrected.

Warp has, according to the page for the on-demand webinar "How Warp builds self improving agents on Claude" on claude.com. The page draws a contrast. "Most teams deploy an agent, watch it work, and move on," it says, while Warp built agents on Claude that study how a team corrects them and then rewrite their own skills to do better next time. In that design the corrections are material that the agent studies, and the agent itself makes the change to its skills. Warp founder and CEO Zach Lloyd and Anthropic's Applied AI team give a technical look at these loops in the webinar.